Support specialists don't need to log into Signal or move between tools to answer survivors who write from that app, because the conversation shows up in their existing console. Survivors, for their part, look up and message the hotline as they would any other Signal contact. This is the design of the Signal integration at RAINN, the Rape, Abuse & Incest National Network, whose CTO, William Bondurant, described it as end-to-end encrypted and said RAINN's system retains no survivor personally identifiable information (PII).